An energy company runs a multiagent session on Claude Managed Agents in which several agents handle outage reports, and three of them call a grid-data MCP server. The server's admin form asks which callers to allow. The team also expects to add agents next quarter.

They are using workload authorization grants (WAG), a by-request beta on the Claude API in which agents authenticate as themselves. Besides the issuer URL that identifies the organization, registration might call for two more values.

The first is agent IDs. The list must name every agent in the multiagent session that calls the server, so all three go in. An inline agent uses the identity of the session's agent.

The second is a workspace ID, which should be that of the workspace where the sessions run. It covers all agents in that workspace, both today's and those created later.